**Five mix-ups to avoid when planning for Claude Sonnet 5.6**

Teams that borrow a migration plan written for a different starting model tend to pick up the wrong tasks. These mix-ups concern Messages API code.

**Reusing a Claude Sonnet 4.5 plan for Claude Sonnet 4.** The copied plan misses two jobs: updating the text editor and code execution tools, and handling the context window stop reason. It also includes one that Claude Sonnet 4 doesn't have, replacing the `output_format` parameter.

**Giving a Claude Sonnet 5.5 plan to a team on another model.** Claude Sonnet 5.5 is the single starting model with no step for replacing forced tool use. A team on any of the other six models must move to `auto` and strict tools, and the borrowed plan won't say so.

**Dropping the traffic ramp from a Claude Sonnet 5.5 plan.** Moving heavy traffic gradually on the Claude API appears for Claude Sonnet 5.5 only, so a plan copied from another model leaves it out.

**Treating history and replay as one rule.** Sending the full history when a conversation changes models applies to everyone. Replaying stored conversations through the account that produced them applies to Claude Sonnet 5, Claude Sonnet 4.6, Claude Sonnet 4.5, Claude Sonnet 4, and Claude Haiku 4.5, and isn't a step for Claude Sonnet 5.5 or Claude Haiku 5.5.

**Assuming schema work is only for older models.** Any code that uses structured outputs or strict tools on Claude Sonnet 5.6 handles output that fails the schema and removes nonstandard keywords from those schemas, regardless of where it started.